# Troubleshooting: only test users can sign in with Claude

**Symptom:** People on your app's test list sign in normally, but others can't. This entry covers Sign in with Claude (beta) OAuth apps in the Claude Console that are meant for the public and follow the standard review path.

**The app is still in testing.** New apps admit only test users, and the creator is already one, so sign-in may work for you and fail for a teammate. On the **Settings** tab, enter the teammate's Claude account email address under **Test users**, click **Add**, and click **Save changes**.

**The first review is pending or failed.** Check the status on the app. While a first submission is **In review**, test users can still get in, and general access comes with **Active**. **Not approved** keeps the app limited to test users. Ask Anthropic support for a new review. Anthropic usually emails the outcome to the person who published the app, so check that inbox.

**Someone edited the homepage's hostname on the live app.** Adding, removing, or changing it restricts sign-in until Anthropic approves. Moving from `example.com` to `www.example.com` or to another subdomain counts. Restoring the old value won't remove the restriction.

**The hostname resembles Anthropic's names.** Sign-in is limited to test users when the homepage's hostname contains or imitates `claude` or `anthropic`.

**A change to the live app was declined or has waited too long.** The same limit applies when Anthropic declines a change or when 14 days pass without approval. Saving a further edit doesn't reset that 14-day count.